A product manager wants to try a few customer emails on Claude to see whether drafting replies is worth a project. His engineers are busy, and he assumes that he must wait until someone writes an integration.

He can start experimenting himself. A reference answer in the Claude Cookbook's retrieval augmented generation guide, published July 2, 2024, named two ways to experiment with Claude: claude.ai and Anthropic's web Console.

API calls were not on that list. In the guide's recorded evaluation, a generated answer offered claude.ai plus the Quickstart guide and an API call, and the judge, Claude 3.5 Sonnet, marked it incorrect because the API route was a different method from the web Console. Going by the July 2024 answer, the manager opens claude.ai or the web Console and tries his sample emails there.